**`rm` approval in Claude Code 2.1.330**

`rm` commands with certain targets need approval more often as of Claude Code 2.1.330. The release widened the set of `rm` commands that ask first when they are aimed at the root, the home folder, a top-level folder or the working folder. Where nobody is able to answer the approval request, Claude Code refuses the command.